**`agent.thread_message_received` can mark the start of work**

`agent.thread_message_received` is the event under which a subagent gets its assignment on its own stream in a Claude Managed Agents (beta) multiagent session. When the coordinator delegates a task, that one message has two records:

| Stream | Event for the delegated task |
|---|---|
| Primary (session-level) | `agent.thread_message_sent` |
| Child thread's own stream | `agent.thread_message_received` |

On a child stream the event can therefore be the incoming task itself. A handler that translates `_received` into "a subagent finished" gives the wrong answer as soon as it is attached to a child stream.